Before leaving for the day, Marco, a mobile developer, tries to hand a long refactor to Claude so that it runs somewhere other than his laptop. The attempt is refused, and starting it from the Desktop app makes no difference.

Marco's employer uses Claude Code on Claude for Enterprise with Zero Data Retention (ZDR) enabled. What he tried to start is a cloud session, and ZDR disables cloud sessions, including ones started from the Desktop app. The reason is storage: a cloud session needs its session data kept on the server, conversation history with prompts and completions included. The unified Chat and Cowork experience is disabled under ZDR as well, because it requires cloud sessions. Both blocks are enforced in the backend. Marco can still run the refactor with Claude Code in his terminal, where ZDR covers the inference calls.